`client.beta.sessions.delete` is the Ruby SDK method that deletes a Claude Managed Agents session. It sits in the same `client.beta.sessions` namespace as `create` and takes the session's ID as a positional argument. It should not be confused with `client.beta.sessions.resources.delete`, which detaches a resource from a session, or with `client.beta.environments.delete`, which targets an environment.

```ruby
# Delete a session
client.beta.sessions.delete(session.id)
```